"Is there a trash folder?" asks the designer of a translation workbench, who wants an undo option after users remove the glossaries that Claude consults. The developer also wonders whether unused glossaries disappear on their own.

The Claude Files API has no recovery step: deleted files cannot be recovered. Idle files do not vanish either. A file persists until it is deleted with `DELETE /v1/files/{file_id}` or until it reaches its `expires_at`, the expiration timestamp optionally set at upload. An undo option would need the workbench to keep its own copy and upload it again. The Python SDK deletes a file like this:

```python
client.files.delete(file_id)
```

A deleted file becomes inaccessible through the API shortly after deletion, but it may persist in active Messages API calls and their associated tool uses, such as a translation already under way. Files that users delete are deleted in accordance with Anthropic's data retention policy.